Raising the temperature, the parameter that controls randomness in a language model's predictions, leads to outputs that are more creative and diverse. The phrasing varies, and in fiction the answers themselves vary as well. Lowering the temperature has the opposite effect: outputs become more conservative and deterministic, keeping to the most probable phrasing and answers. With Claude, more deterministic does not mean fully deterministic, even at a temperature of 0.